A tabletop role-playing assistant logs only "400" when a campaign chat fails, so its developer has been reading whole transcripts to guess at the cause. Logging the full Claude API message would point to the spot:

```text
messages.{i}.content.{j}: Invalid `signature` in `thinking` block. The block is bound to a different conversation. Remove the block, or set `thinking.block_binding.prefix_mismatch_behavior` to "drop_block".
```

This `invalid_request_error` means that a thinking block, reasoning the model produced earlier and the app sent back, failed the prefix check. That check concerns what comes before the block: `system`, `tools`, and the earlier messages.

The opening `messages.{i}.content.{j}` gives the position of the first failing block, by message and by content block within it. The `"drop_block"` setting needs the `thinking-binding-controls-2026-08-01` beta header. Removing the block by hand also means stripping every later `thinking` and `redacted_thinking` block.